**Q: I set `stream` to `true` in the Python SDK and now I'm handling raw events. Is stitching them together myself really the intended way?**

There is an easier route. The Messages API `stream` parameter is an optional boolean that incrementally streams the response using server-sent events, and when it is `true` the SDKs return a raw event stream, which is what you are seeing.

In the TypeScript, Python and Ruby SDKs, the recommended way to stream is `messages.stream()`. That method sets `stream` for you and accumulates the events into the final message, so your Python code no longer has to assemble the message from individual events.